**I assumed I'd have to choose between setting a permission policy and setting the on/off default for the Claude Managed Agents toolset. Can I really not have both?**

You can have both, side by side in the same object. The `default_config` of the `agent_toolset_20260401` entry, which holds the toolset-wide defaults, accepts `enabled` and `permission_policy` together:

```json
"default_config": { "enabled": true, "permission_policy": { "type": "auto" } }
```

Here `enabled` turns the toolset on by default, while `permission_policy` selects `auto`, the policy under which a tool call can pause for your approval. When nobody is watching the run, answer a paused call with `deny`, and never answer `allow` to every one. Per-tool exceptions, such as disabling `bash`, go in the neighbouring `configs` array. Send the entry to `POST /v1/agents` with `anthropic-beta: managed-agents-2026-04-01`.